Months after an export, a construction firm's data engineer opens a folder of Claude activity JSON and cannot tell which query produced it, when it ran, or whether anyone has edited a record since.

What is missing is chain of custody, a traceable account of where each record came from. Records exported from the Compliance API should be stored with provenance metadata made of four items: the source endpoint, the query parameters, the run timestamp, and a content hash of each record.

For an Activity Feed pull, the stored note could follow this outline:

```text
source endpoint:  /v1/compliance/activities
query parameters: limit=5000, before_id=activity_01DeFgHjKmNpQrStUvWxYzAb
run timestamp:    <time of the export run>
content hash:     <hash of this record>
```

The export job computes the hash itself, one per record, since the list endpoints return no checksum. Recomputing it later shows whether the stored copy still matches what was exported.